**Does my code have to be on GitHub to deploy it on Railway?**

No. GitHub is one of four starting points that Railway names in its Claude Marketplace listing. You can also ship from a local directory on your machine, from a Docker image, or from a one-click template. Railway says deployments come with automatic TLS, the encryption protocol behind HTTPS connections. So a project that lives only in a folder on your laptop, or one already packaged as a Docker image, can be deployed without pushing it to GitHub first.